Ten-second sync spacing with log-only deletions takes two keyword arguments in a Python worker for self-hosted Claude Managed Agents memory stores (beta). The environment key authenticates the client as `auth_token` and is also passed to the worker. The working directory has to exist beforehand, and `SIGINT` or `SIGTERM` cancels the running task. The class doing the work is `EnvironmentWorker` from `anthropic.lib.environments`.

```python
import asyncio
import contextlib
import os
import signal
from anthropic import AsyncAnthropic
from anthropic.lib.environments import EnvironmentWorker


async def serve() -> None:
    key = os.environ["ANTHROPIC_ENVIRONMENT_KEY"]
    env_id = os.environ["ANTHROPIC_ENVIRONMENT_ID"]
    async with AsyncAnthropic(auth_token=key) as client:
        worker = EnvironmentWorker(
            client,
            environment_id=env_id,
            environment_key=key,
            workdir="/workspace",
            memory_sync_interval=10,
            memory_sync_deletions="log_only",
        )
        run_task = asyncio.create_task(worker.run())
        loop = asyncio.get_running_loop()
        for sig in (signal.SIGINT, signal.SIGTERM):
            loop.add_signal_handler(sig, run_task.cancel)
        with contextlib.suppress(asyncio.CancelledError):
            await run_task


asyncio.run(serve())
```